`{"type": "disabled"}` is the value of `advisor` that removes the advisor, a model consulted for guidance, from a Claude Managed Agents (beta) agent. It goes in the `multiagent` block of an agent update:

```json
{
  "multiagent": {
    "type": "multiagent_20261001",
    "advisor": { "type": "disabled" }
  }
}
```

When the agent already has the `multiagent_20261001` type, any setting missing from the update retains its stored value. The `subagents` and `workflows` settings can therefore be left out and stay as they were. The same rule means that an update without `advisor` does not remove the advisor. Amazon Bedrock doesn't support this type.